Claude Managed Agents, the feature behind agents built in the Claude Console, has one required beta header: `managed-agents-2026-04-01`. A beta header opens access to experimental features and new model capabilities before they become part of the standard API. Managed Agents is in beta on the Claude API and on Claude Platform on AWS, and the Console agent builder is in beta as well.